Reading a single value is enough to get an overview of what Anthropic has open against a Claude Platform user profile. A profile with two open restrictions and no ban reads `restricted`, as does a profile with just one. As soon as a ban is among the open actions, the value is `banned`. A profile showing nothing open reads `unrestricted`. The field holding this summary is `enforcement_status`.